**Forcing tool use with async tools**

Forcing tool use, which requires Claude to call a tool, is supported with async tools in the Claude Messages API. The support is conditional: it applies where the model and the thinking setting allow forced tool use. A forced choice can pick the wait tool, the async tools entry that Claude calls to wait on calls that are still running.